# Code review: a script that "adds" a Plugin to a Claude Tag Bundle

A teammate submitted this shell script, meant to add one Plugin to a Claude Tag Bundle through the Claude API's beta Update Bundle Plugins endpoint. A Bundle is the object that holds a list of Plugins.

```bash
# add-plugin.sh
curl https://api.anthropic.com/v1/organizations/claude_tag/bundles/$BUNDLE_ID/plugins \
    -H 'Content-Type: application/json' \
    -H 'anthropic-version: 2026-10-21' \
    -H 'anthropic-beta: experimental-claude-tag-2026-10-21' \
    -H "Authorization: Bearer $ANTHROPIC_API_KEY" \
    -d '{"plugin_ids": ["plugin_01JyHfbRkZvD1gW7oTqXc3Ne"]}'
```

**What is right.** The URL, the two Anthropic headers and the Bearer authorization form a correct call.

**Blocking: this does not append.** `plugin_ids` overwrites the entire list. If the Bundle holds five Plugins today, it holds only `plugin_01JyHfbRkZvD1gW7oTqXc3Ne` after the script runs. To add one, the body must list the five existing entries as well as the new identifier. Sending existing entries back unchanged is allowed, since a Plugin the Bundle already holds can always stay.

**Blocking for the planned follow-up.** The pull request proposes a "no change" mode that sends `{"plugin_ids": null}`. That body clears the Bundle, and so does `{"plugin_ids": []}`. Only a body without the `plugin_ids` field leaves the list untouched.

**Worth a comment in the script.** When two updates reach the same Bundle, the later one wins. If two people run the corrected script from the same starting list, each adding a different Plugin, the second request's list replaces the first, and the first person's addition is gone.